Sticky notes cover the whiteboard at a pet-boarding booking service, each naming a task for retiring the early link between Claude and the reservations server, and nobody agrees on the order. The link is an MCP tunnel in Claude Enterprise whose page says "This is a beta tunnel". It can't be upgraded in place, and its replacement follows seven steps:

1. Set up a new tunnel.
2. Add the new connectors.
3. Move members to the new connectors.
4. Remove the old connectors.
5. Stop the old install.
6. Archive the old tunnel.
7. Delete the old credentials.

One note proposed deleting the old connectors as soon as the new ones exist. They stay until step 4, which waits for members to connect again. Step 6 deserves care too, because archiving is permanent.